Mariana builds Python web services and is browsing the Claude plugin marketplace on claude.com for something that covers how an API's front door is put together: the web framework, request validation, authentication, limits on request rates and the published API description. She wants to know whether any listing touches those topics before she opens it.

Pyvar Arch API Gateway is a plugin in that marketplace whose listing names those subjects. Its one-line summary reads: "Arch: FastAPI, Pydantic v2, JWT and API-key auth, orjson, rate limiting, OpenAPI". The word "Arch" there marks it as architecture material, and the summary names two kinds of authentication, JWT and API keys. The plugin is filed under three categories: Engineering, APIs and Code. Its listing page carries an "Add to Claude" button, which Mariana can use if those topics match what she needs.